Aiko's TypeScript build for a remote tutoring site complains when she passes a video tag to the function that displays a shared screen, even though a video element is what her code was told to use.

The mismatch lies in the type definitions of the Zoom Video SDK for Web. The partner-built Zoom plugin's web reference explains that the SDK types expect `HTMLCanvasElement` even when a video element is used for screen sharing. The workaround is a cast through `unknown` to `HTMLCanvasElement`:

```typescript
const video = document.getElementById('share-video') as HTMLVideoElement;
await stream.startShareView(video as unknown as HTMLCanvasElement, userId);
```

Here `stream` is the media stream and `userId` identifies the person sharing. The reference applies the same cast when sending a share through a video element, as in `stream.startShareScreen(video as unknown as HTMLCanvasElement)`.